**Q: I build links that open Claude Code in VS Code with a prompt already filled in. Is there a cap on how long the prompt can be?**

Yes, the cap is 5,000 characters. In the Claude Code VS Code extension, version 2.1.333 (November 30, 2026) changed links of this form to refuse prompts over that length:

```
vscode://anthropic.claude-code/open
```

A longer prompt is refused, so if you generate these links from templates or pasted text, count the prompt's characters before you build the link and keep the total at 5,000 or under. When a link with a very long prompt stops working after an update, this limit is the first thing to check.